**`WorkspaceRemoveResponse` (Claude API)**

`WorkspaceRemoveResponse` is the object returned by the Claude API's Remove Federation Rule Workspace endpoint, which removes a workspace from a workload identity federation rule. It has three fields:

```
type: "federation_rule_workspace_deleted"
federation_rule_id: string
workspace_id: string
```

The `type` field is `"federation_rule_workspace_deleted"`, which is also its default. `federation_rule_id` holds the tagged ID of the federation rule, and `workspace_id` holds the tagged ID of the workspace named in the delete request.